**I already chat with Claude all day. Isn't that the same thing people mean by working "agentically"?**

They are different ways of working. The Claude Academy course AI Fluency for Scientists (beta) explains that in a chat you direct every step, so the AI saves you time only while you are there. Working agentically means handing over a whole workflow and then checking whether you can trust the result. The course's part "Learn to work agentically" teaches both the handover and the check. It is meant to leave you with a tested skill that does part of your work the way you would, and an agent that reports on your field every week.